# Looking for every type in a single module

A moving company's developer is building an agent that gathers van-rental quotes in a browser. He found the driver base class and assumes the argument types for each action sit beside it.

For the browser toolset class, in beta in the Python and TypeScript SDKs, the imports are split. The base class and the result and context types come from one module. The member input types, which describe each action's arguments, come from another.

```python
from anthropic.tools.browser import (
    BetaAbstractBrowserToolset20260801,
    BetaBrowserNavigateResult,
    BetaToolsetCallContext,
)
from anthropic.types.beta import BetaBrowserNavigateInput
```

TypeScript divides them the same way:

```typescript
import {
  BetaAbstractBrowserToolset20260801,
  type BetaBrowserNavigateResult,
  type BetaToolsetCallContext
} from "@anthropic-ai/sdk/helpers/beta/toolsets";
import type { BetaBrowserNavigateInput } from "@anthropic-ai/sdk/resources/beta";
```

`BetaBrowserScreenshotInput` and `BetaBrowserLeftClickInput` sit with `BetaBrowserNavigateInput`, while `BetaScreenshotResult` and `BetaURLContext` sit with the base class.